An engineer on a ski resort's lift-and-lodging assistant tried trimming tool descriptions to shorten replies from the Claude API. Two runs of the untouched version differed by 0.6 seconds, and the trimmed version came in 0.4 seconds quicker. He is about to record "no effect" and delete the patch.

The accurate verdict is "can't tell". In a Claude API latency comparison, the noise is the gap between two runs of the current setup on the project's eval, the tasks that score answer quality. His 0.4 seconds sits inside that 0.6-second gap, so the test could not separate the change from ordinary variation. That is different from showing the trim did nothing: it may help, and this measurement was unable to see it. "Can't tell" is a result in its own right, and he reports it with the number of tasks and runs behind it.